**Keeping Desktop's policy in force after adding managed settings**

Claude Code stops honoring the policy passed to it by Claude Desktop as soon as a computer gains managed settings, unless those settings say otherwise. This matters when turning off SSH and WSL preview scripts with `disableRemotePreviewScripts` on a machine that has received no Claude Code managed settings so far. The new settings need one more key, `parentSettingsBehavior`:

```json
{
  "parentSettingsBehavior": "merge",
  "disableRemotePreviewScripts": true
}
```

Windows administrators face a second side effect: a newly created managed settings file removes WSL sessions for users until they are explicitly allowed.